**Agentic turn versus request in task budgets**

"Agentic turn" and "request" are different units in Claude's task budgets (`task_budget` in `output_config`, beta header `task-budgets-2026-03-13` on the Claude API). A turn begins with a user message that carries no tool results, and it can run across several requests. A typical shape is an opening request with the user's message, followed by requests that resend the history with one more tool result attached. Every one of them spends from a single budget, so returning a tool result does not grant a fresh total.